**HTTP 200, blank reply from Claude. My monitoring says everything is healthy. What am I missing?**

Most likely a refusal, which is the Claude API's response when a request is declined. A refusal is delivered as a 200 response, so no error is raised and status-code monitoring has nothing to flag. When the refusal arrives before any output has been produced, the `content` array is empty. The relevant fields look like this:

```json
{
  "stop_reason": "refusal",
  "content": []
}
```

Change the order of your checks. Read `stop_reason` first and see whether it equals `refusal`, then touch `content` only after that test. Code that goes straight for the first item in `content` has nothing to read in this case.